Six calendar rows at three candidate designs each come to 18 designs and roughly 90 Canva API calls. Claude lays out those four numbers and asks the owner of the sample HVAC company Okonkwo Mechanical for a go-ahead before anything is generated. The owner says yes at the default of 3 candidates per row, which then stays fixed for the session. In `okonkwo-campaign.md`, the worked example of the social-content-engine skill in Anthropic's small-business plugin, this step is called the generation budget.